A call center voice agent has to answer in real time. A fraud check is useful only if it finishes before the payment authorization times out. A summary of an earnings call is worth less to traders once the market has already reacted. These cases stand for three reasons to cut response time on the Claude API: real-time experiences, dependencies with a deadline, and outputs that lose value with delay. They are the motivating examples in the Claude Cookbook's "Latency Optimization on the Claude API" notebook.